# How to place an incident's onset against a deploy

These steps follow the checklist for the `incident-investigate` skill in Anthropic's claude-tag-oncall plugin. They apply when a recent deploy looks like the cause of an alert.

1. **Check that the data is current.** Read the timestamp of the newest point before anything else. A stalled feed is a finding in itself and never means "looks fine". The full rule, "Confirm evidence is current before citing it", is under "Digging deeper" in the skill.
2. **Align the clocks.** Make sure the dashboard, the alert, the deploy tool and the chat are all read in one timezone. An offset of one hour manufactures false "just before" correlations.
3. **Use traffic share instead of the marker.** "Deployed at 14:08" may record only when the rollout started. Place onset against per-version traffic share over time.
4. **Choose the control for the question.** To answer "when did it start?", compare with the minutes just before onset, where the step shows. To answer "is this level unusual?", compare with the same hour on previous same-weekdays, because traffic has a daily and weekly shape.
5. **Rule out new instrumentation.** A ratio that steps from nothing to the alert level exactly at the deploy and then stays flat may be a new metric counting failures that the old build produced silently. See whether the metric had data before the rollout before calling it a regression.
6. **Confirm the symptom persists.** Before naming the deploy as the live cause, check that the problem is still present. The skill states this as "A blame verdict names what started it, not what is happening now".